Creating a company, retrieving a company or its departments, and checking on onboarding are the tasks named by five tools that Claude can use with a Gusto account. The company tools are `create_company` and `get_company`, departments are covered by `get_departments`, and onboarding has two tools, `get_company_onboarding_status` and `get_company_onboarding_package`. They come with the Gusto plugin for Claude, which appears in the marketplace on claude.com.